A bucket's default encryption key on Google Cloud Storage is set by the setup file when you prepare customer-owned storage for Enterprise Frontier Safeguards (beta) on Claude Platform, and you shouldn't change it afterward. Anthropic uses the key in place at activation as its reference. Whenever the bucket is attached to a workspace, whether for the first time or later, Anthropic confirms that the current default key is still that one.